**Q: I awaited `batches.create` in TypeScript and expected Claude's answers, but I only got a batch object. How do I wait until it's actually finished?**

The Claude Message Batches API is asynchronous, so creating a batch only submits it. To wait, poll `client.messages.batches.retrieve()` with the batch's `id` until `processing_status` equals `"ended"`. In this TypeScript SDK example, `client` is your `Anthropic` instance and `messageBatch` is what `create` returned:

```typescript
let batch;
while (true) {
  batch = await client.messages.batches.retrieve(messageBatch.id);
  if (batch.processing_status === "ended") break;
  await new Promise((resolve) => setTimeout(resolve, 60_000));
}
```

The loop sleeps 60 seconds between checks, which is one reasonable example interval. After it exits, the batch is complete and you can read the responses with `client.messages.batches.results(messageBatch.id)`.